**Which hosting providers have their own walkthroughs for running Claude Managed Agents tools on their platform?**

Eleven platforms have provider-published guides for self-hosted sandboxes, the beta Claude Managed Agents feature that runs an agent's tool calls on infrastructure you control while Anthropic runs the agent:

- AWS Lambda MicroVMs
- Blaxel
- Cloudflare
- Daytona
- E2B
- Fly.io
- GKE Agent Sandbox
- Modal
- Namespace
- Superserve
- Vercel

Each guide comes from the provider and covers its own platform. The list isn't a restriction: the worker process that executes the tool calls can be built on any sandboxing platform, and for Kubernetes there is a Helm chart.